**Q: I'm a bit lost on captions in the Zoom Meeting SDK for Windows. Are typed captions and automatic transcription one feature, and who gets to switch them on?**

They are separate features, according to the Zoom plugin's Windows Meeting SDK captions guide, and you enable the one you need. With manual closed captions, the host assigns someone to type captions; the guide's example turns them on with `EnableCaptions(true)` and `EnableMeetingManualCaption(true)`. Live transcription is automatic speech-to-text with optional translation, and it is started with `StartLiveTranscription()`. Both are provided through `IClosedCaptionController`. As for who can switch them on, the guide warns that most enable/disable operations require host privileges.